**Q: I'm new to plugins and noticed something called pdf-token-saver inside the PDF Token Saver listing. What jobs does it cover, and when is it supposed to be used?**

`pdf-token-saver` is one of the two components of the PDF Token Saver plugin in the Claude marketplace. Its description names four purposes: summarizing a PDF link, reading a paper or report, answering a question about a PDF, and saving tokens when PDFs use up the usage limit. On when to use it, the description says, "Use for every link to a PDF, one or several, and to read an attached scan." A message with a single PDF link qualifies, as does a message with three links, and so does a scanned document attached to the conversation.